The working copy of a Claude-powered ski resort concierge still holds the last experiment its developer tried, which scored worse than an earlier version. The summary file describes round four, and the results page is two rounds old.

Eval hill-climbing on Claude Platform, which improves an app through repeated eval runs and code changes, ends with three cleanup steps in order:

1. Put the codebase at the version that won on test, whichever round that was.
2. Rewrite `narrative.md` one final time, with the final status table on top and the executive summary below it.
3. Regenerate `report.html` one final time, using either the full or the lite builder.

After that, the code and both files describe the same winning version, and `report.html` is where a reviewer goes for per-case detail.